A language-learning app routes simple grammar questions to Claude Haiku 4.5 and harder essays to Claude Opus 5.6, both through Amazon Bedrock's `bedrock-runtime` endpoint. Once the team turned on live "what Claude is doing" lines for both routes, the Haiku route began failing with 400 responses.

This is a known caveat of thinking titles, the beta status lines enabled with the `thinking-display-titles-2026-12-01` header and `thinking.display` set to `"titles"`. On `bedrock-runtime`, Claude Haiku 4.5, Sonnet 4.6, Opus 4.5 and Opus 4.6 are listed as beta, yet these Claude 4.6 and earlier models might refuse the header with a 400 error. When that happens, drop the header from the affected requests and choose a display value other than `"titles"`. Claude Opus 5.6 is listed on that endpoint without the warning, so the essay route can keep its titles.